**Does the self-hosted Claude Managed Agents server log in to Postgres with my admin account?**

In the Kubernetes install, it logs in as a role of its own, `cma_server`. You use the administrator account, for example through `psql`, to create that role and its database. Put the `PG_PASSWORD` that you generated with `openssl rand -hex 32` in place of `...`:

```sql
CREATE ROLE cma_server LOGIN PASSWORD '...';
GRANT cma_server TO CURRENT_USER;
CREATE DATABASE cma_server OWNER cma_server;
```

Then name the role and database in the server chart's values, with your database's address:

```yaml
database:
  url: host=10.20.0.5 port=5432 user=cma_server dbname=cma_server sslmode=require require_auth=scram-sha-256
```

If the database doesn't store passwords as SCRAM, leave out `require_auth`.